A contractor inherits a Terraform repository in which a machine identity from the client's Anthropic organization appears only as an opaque ID. He wants to learn what people call it and whether anyone wrote down its purpose. The Anthropic Terraform provider's `anthropic_service_account` data source returns three read-only String attributes that describe a service account, which is a named non-human identity within the caller's organization. The `id` attribute is the ID of the service account. The `name` attribute is a slug identifier that an admin chose. The `description` attribute is free text, and because it is optional, the contractor may find that nobody supplied one. To read all three, he passes the ID he found to the data source's required `service_account_id` argument.